**Questions and answers: who does what with the Scalable Capital plugin for Claude**

*What can a user manage through the plugin?*
The Scalable Capital plugin, which connects Claude to Scalable Capital, covers the management of watchlists, price alerts, portfolio groups and savings plans.

*Does it handle trades?*
It lets users prepare buy and sell orders, and its listing in the Claude marketplace describes these as "supported" orders. A complete preview and the required acknowledgements come with the preparation.

*What does the user have to do for each order?*
Two things. The user confirms the order in chat and approves it in the Scalable App on their phone.

*Does Scalable Capital check what Claude says or does?*
No. The listing states that Scalable Capital does not review or monitor Claude. It also warns that AI makes mistakes.

*Is Scalable Capital giving investment advice through the plugin?*
According to the listing, Scalable Capital does not provide investment advice.

*Whose terms govern Claude's responses and actions?*
The listing's wording is: "Claude's responses and actions are subject exclusively to the terms of Anthropic."

*Who carries the investment risk?*
The user does. The listing tells users directly that they bear the risks of investing.